An engineer at a small startup is building his first AI agent and is unhappy with the code that his prompts produce. Before spending time on a recorded talk, he wants to know whether it addresses those two problems. The on-demand webinar "How Cursor is pioneering new coding frontiers with Claude Opus 4," on claude.com, lists both among its topics: best practices for building AI agents and best practices on prompt engineering for coding.

Two further subjects are covered. One is how Cursor, the maker of an AI code editor, optimizes Claude's performance, including technical strategies for optimizing performance. The other is how to get the most from Claude Opus 4, with expert insights on that model. The speakers are Dianne Penn and David Hershey of Anthropic and Aman Sanger of Cursor.